A clinic director whose students record every matter in case-management software is tired of seeing the same details typed twice. He wonders whether an AI intake write-up could draw straight from those records.

For Clio users, that link is not available yet. The README of Claude for Law School Clinics, a plugin in Anthropic's claude-for-legal repository, notes Clio as an optional future integration and says that 120+ law schools use Clio for case management. The plugin starts with file upload, so his students upload case material as files.

The README also says what a Clio connector would add. It would let two commands pull case data directly: `/client-intake`, which runs a structured intake with conflict flags and triage, and `/status`, which writes case summaries for a client, internal or court audience.